# Design note: where Claude Code repeats Claude's reply outside the conversation

Claude Code can show part of Claude's reply in two other places: your external editor and desktop notifications from your terminal. Each has a Boolean key in `~/.claude.json`, and their defaults are opposite.

**The editor is opt-in.** `Ctrl+G` opens the prompt being typed in your external editor. With `externalEditorContext` at its default of `false`, the buffer holds only that prompt. Setting it to `true` places Claude's previous response at the top as `#` comment lines, so you can read it as you compose. Claude Code retains the final 50 lines of the response and marks the cut with `# … (earlier output truncated)`.

**Notifications are opt-out.** The key `showNotificationPreviews` defaults to `true` and requires Claude Code v2.1.348 or later. While it is `true`, a notification can carry the session's name plus the opening of Claude's reply or question. When it is `false`, a generic message appears instead, for example `Claude is waiting for your input`. Previews are being rolled out gradually, and the **Show previews in local notifications** row shows up in `/config` when the rollout reaches you.

| | `externalEditorContext` | `showNotificationPreviews` |
| :- | :- | :- |
| Default | `false` | `true` |
| Part of the reply shown | Last 50 lines | The start |
| Location | External editor buffer | Desktop notification |

Someone who wants the response beside their draft but prefers short, generic notifications reverses both defaults:

```json
{
  "externalEditorContext": true,
  "showNotificationPreviews": false
}
```